# Run sheet for the hour that a vendor's Verification Portal link stays valid

A software vendor whose product uses Claude can ask a customer to apply to Anthropic for zero data retention or Enterprise Frontier Safeguards (EFS, in beta). The vendor supplies a link to the Verification Portal, Anthropic's site for applying to programs, and the link lasts about an hour. This sheet is for the Organization Admin who uses it.

**Before asking for the link.** If the company has several Claude organizations, settle which one applies. That choice comes before the link is opened. Request a fresh link from the vendor only when everything is ready.

**With the link open**

1. Sign in to the company's Claude organization.
2. Click **Link profile**, which ties the organization to your user profile at the vendor.
3. Open **Enterprise Frontier Safeguards** among the programs on offer and begin the application.
4. Work through the prompts.

**Two prompts to expect**

- The form might ask how you're applying. The answer is **From a platform's link**, since the portal calls a vendor a platform or partner.
- Linking a cloud account might bring up a question about internal use or customer use. Answer carefully, because a later change can take a support request. The same distinction returns during EFS setup, once for each organization, and there a selection of **Customer use** is one that the company can't undo itself.

**Before closing the browser.** Read the application's page after submitting. **In review** confirms that the application went in. If the page instead carries a message that the organization isn't eligible yet, the portal sent nothing, and no decision will come.